**A loop is missing after reopening a Claude Code session**

When a loop is gone from a reopened Claude Code session, running the same `/loop` command again restarts it. This is how a self-paced loop, whose interval Claude picks, gets going again. A task may also be absent because it was a recurring task past its expiry, a one-shot task whose time went by, or one dropped by choosing `Exit and stop tasks` when exiting between turns. Other tasks made with `CronCreate` return when you reopen the session using `claude --resume` or `claude --continue`.